**A thread works on Foundry, but do fallbacks come with it?**

Not according to the documentation, which covers server-side `fallbacks` with a thread only for the first-party Claude API, so Microsoft Foundry and Claude Platform on AWS users should not assume the pairing works. Plain threads do run on all three of those platforms as a beta, and so does the MCP connector. Both are unsupported on Vertex AI and Amazon Bedrock. The feature is called message threads, and its beta is `message-threads-2026-08-12`.